**Review Comments on a Proposed Eval Round**

*Proposal under review:* a teammate is hill-climbing a Claude-powered app, meaning repeated rounds of change and measurement against a fixed eval. After a stall, they found that the rubric contradicted the prompt. Their plan reads: "Fix the rubric, overwrite the grades for all variants, paste the provider facts into two more places in the artifact, and carry on from the current best."

**On overwriting the grades.** Re-grading all variants is right, but hold the overwrite until old and new grades have been set side by side. Count the cases that moved and see whether the order of variants is the same.

**On carrying on from the current best.** That step depends on the comparison. It is fine provided the same variant still wins and its margin over the baseline, the starting version, is intact. Should another variant take first place, or the margin fall to noise, the rounds so far were chasing a faulty signal. In that event, present a before/after table and put a restart from baseline up for decision.

**On pasting the provider facts again.** The artifact (the content being tuned) already contains them, and the transcripts show they are not being reached. This finding has also come up in earlier reviews, and that provider underperforms whichever feature a round addresses. All three are marks of a structural failure. Consolidate the duplicated facts into a single table and fix the routing. If the file has become a monolith, split it. Extra copies of unreached content are what to avoid.

**Requested changes:** add the grade comparison, make continuation conditional on its result, and replace the paste with a reorganization.